**Which command signs me in to a self-hosted Claude Managed Agents server, and what does it leave on my machine?**

The command is `cma-server-admin login`, followed by the server's URL. Run it from the top of the extracted archive:

```bash
./cma-server-admin login https://cma.example.com
```

A browser opens on your identity provider's sign-in page. After that, the command writes a profile for the `ant` CLI under the name `cma-server`.

Your administrator must already have registered the login application and added it to the server's issuer entry. Some providers, including Microsoft Entra ID, also need a `-listen` flag on the command. One step remains afterward: export `ANTHROPIC_BASE_URL` with the same URL in that terminal, since `ant` can otherwise send requests to `api.anthropic.com`.